A budget officer at a university asks a research programmer, Noor, for a daily breakdown of the institution's usage. Noor requests the report and receives HTTP status 400 in place of the data.

The error code from the Claude API's beta Organization API is `too_many_report_groups`. It means that a day in the report has usage in more groups than the report can return. The error message names the endpoint to use instead, so Noor reads the message and sends her request to the endpoint it gives.

She should not mistake this for `report_page_too_large`, another 400 error about reports. That one says a page holds too much usage and is fixed by sending a lower `limit` and paging. With `too_many_report_groups`, whose details type is `BetaTooManyReportGroupsErrorDetails`, the documented route is a different endpoint.